Claude Opus 5.5, according to Anthropic, performs at the level of Claude Fable 5.1 on most work and costs about 40% less to run than Claude Opus 5 on typical workloads. Each half of the claim carries a condition. The performance match with Fable 5.1 is stated for most work rather than all work, and the saving against Opus 5 is an approximate figure that applies to typical workloads.